**Q: I'd like each model call from self-hosted Claude Managed Agents tagged with the agent that made it. When a subagent makes the call, whose ID shows up?**

The session's agent. The `agent_id` source gives the ID of the session's agent even on a subagent's calls.

Tagging works through `inference.headers`, the file-only map of headers that the server adds to every model call. To meter usage by agent or person, write a value as `{ from: <source> }` instead of a fixed string. Besides `agent_id`, the sources include `request_id` (the model call's ID), `session_id` (the session's ID), and `environment_id` (the ID of the session's environment). These example map entries use header names that you pick yourself:

```yaml
x-agent: { from: agent_id }
x-call: { from: request_id }
x-env: { from: environment_id }
```